**Q: Walk me through it. What is Claude supposed to do with an element template before it starts mapping a claim?**

The element templates in the claim-chart skill of Anthropic's claude-for-legal repository lay out four steps. First, Claude picks the template that matches the pleaded count. Second, it asks the user: "Does your jurisdiction's pattern instruction add, drop, or reword any of these?" Third, if the answer is yes, it edits the element list before any mapping happens. Fourth, it records three things on the chart's `_elements` sheet: the template used, the pattern instruction or statute consulted, and any jurisdiction-specific modifications. The confirmation step exists because the templates are only a baseline, and the jurisdiction's own pattern jury instruction or governing statute controls.